**`a non-ASCII character` in Claude Code header errors**

The phrase `a non-ASCII character` is the general label that Claude Code uses in an invalid header description, the text explaining why a value can't be sent as an HTTP request header. Claude Code names the offending character only if it is a well-known invisible or typographic one, such as a byte-order mark, a zero-width space or a curly quote. Anything else is reported under the general label.